Capturing a legacy system's behavior could mean touching live services, so Anthropic's Code Modernization plugin puts a person's approval in front of that. Contacting production or a third-party service, signing up for an account, and sending or altering real data are all forbidden as ways to get a baseline, except where the plan lists the calls, marks the ones that write, and the person has approved that exact target. Otherwise recordings come from a local run or a named test environment. The rule, "Run the old system only where it is safe", appears in the `modernize-transform` command.